**When your own code should fetch the data**

Tomás is building a chat app for an architecture firm. A side panel has to show project data at a moment his code chooses, whether or not Claude has asked for anything. His first attempt waited for the model to request the data, so the panel often stayed empty.

He needs resources, the app-controlled primitive of the Model Context Protocol (MCP). With a resource, the application code decides when to fetch the data and how to use it. The typical purposes are feeding the user interface and adding context to a conversation. Tools work differently, because Claude decides when those are called.

Tomás publishes the project data as a resource on his MCP server. His app fetches it when the panel opens and displays it, and the same code can also choose to add that data to the conversation as context.